Pre-built binaries of the Lua language server can be downloaded from https://github.com/LuaLS/lua-language-server/releases, which lets someone install the server by hand instead of through Homebrew or a Linux package manager. That route appears under the heading "Manual Installation" in the README of lua-lsp, Anthropic's plugin that provides code intelligence and diagnostics for `.lua` files in Claude Code.